**Why a `sed -i` edit survives a rewind**

An agent runs `sed -i` through Bash on a file that it never touched with Write or Edit. The application then rewinds to an earlier checkpoint (a prompt that started a turn), and the `sed` change is still on disk. This outcome is a limitation of file checkpointing in the Claude Agent SDK. Shell-made changes are reverted only where the main conversation had previously modified the same file with a tool such as Write or Edit. For every other file, TypeScript's `rewindFiles()` and Python's `rewind_files()` leave the Bash command's result in place.